A student who must stop partway through setup keeps their earlier answers. Saying "stop", "pause" or "let me come back to this" prompts Claude to save a partial file at `~/.claude/plugins/config/claude-for-legal/law-student/CLAUDE.md`, marking open fields `[PENDING]` (a different marker from `[PLACEHOLDER]`) and heading the file with:

```
<!-- SETUP PAUSED AT: [section name] — run /law-student:cold-start-interview to resume -->
```

Next time, Claude greets them with a choice between resuming and starting over, and questions that already have answers are not repeated. This is the pause-and-resume rule of the law-student plugin's cold-start-interview skill in Anthropic's claude-for-legal repository.